# Claude on both sides of a pull request review

In Anthropic's AI-native SDLC playbook, Claude holds two roles in code review. It reviews incoming pull requests (PRs) against the organization's policies, and it addresses the comments that reviewers leave on PRs it opened itself.

Traditional review is planned around how much people can read. A PR sits until someone has gone through all of it, quality shifts with the reviewer's workload, and the author chases while the backlog grows. With Claude reviewing, every PR receives the same set of review passes, and the findings come back ranked by severity. Human reviewers then spend their attention on two questions: whether the change does what the plan intended, and whether the risk is acceptable.

The passes are defined in `REVIEW.md`, a policy file that the tech lead writes at the root of the repository. It is divided by what the organization cares about: bugs and logical errors; security and vulnerabilities; and compliance with the spec (`spec.md`), the implementation plan (`plan.md`) and design principles. The same file draws the line between an Important finding and a Nit, and lists what to skip.

A finding informs a decision without making it. Claude's findings neither approve nor block a PR on their own, and branch protection continues to require approval from a code owner. If a platform engineer does want merges gated on findings, the check run publishes its severity counts as a machine-readable tally that can be read for that purpose.

The `REVIEW.md` policy is applied to all PRs, and the findings, fixes, ratings and approvals all land in the PR history. The PR itself is therefore the audit record.